The Activity Feed, part of the Compliance API, keeps an audit record of activity in an organization. Examples of what it records include Claude sign-ins, a change to a member's role, and saves of the Claude Desktop configuration and permission policies. Recording begins when the Primary Owner turns on the **Compliance API** switch under **Organization settings > API**. That switch starts Compliance API recording in every organization under the same parent organization, so what the API captures in those organizations should be checked first.